Badger Maps (Standard), listed in the Claude marketplace for the Badger Maps field sales platform, has four route tools and three check-in tools among its 21 tools. The route tools are:

```
create_route
get_route
list_routes
update_route
```

The check-in tools are:

```
create_checkin
get_checkins
update_checkin
```

Both groups have a create tool, a get tool and an update tool, and the route group also has a list tool.